**"How far along is it?"**

Dispatchers at a moving company kick off a job that reads a season's customer feedback and produces crew scorecards. The developer's progress indicator is a timer that guesses from past durations, and it is often wrong.

When that job is a workflow run in Claude Managed Agents (beta, header `managed-agents-2026-04-01`), real progress information is available. A workflow, the program an agent writes to run many agents and combine their output, can divide its work into phases. A phase is a named stage of the run, such as "Read the contracts" in a legal review or "Score each crew" here. You follow a run's progress by its phase events, which arrive on the session's event stream. The developer replaces the timer with a label that updates from those events.